**Telling which Claude product sent an Inference hooks request**

Requests reaching a Claude Enterprise organization's AI security server through Inference hooks carry a product label. Typical labels are `cowork`, `claude-code`, and `claude-ai`. The label `config-test` marks a connection test or one of the automatic recovery checks made by the circuit breaker. Because the set of labels can grow, model it as a free-form string, and never turn a request away only because its label is new to your server. The label is found in the `application` field of the frame's `source` object, written `source.application`.